Choosing between a sandbox that Anthropic manages in the cloud and one hosted on your own infrastructure is a configuration decision, kept apart from the agent's model, prompt and tools. The cloud option supplies a secure sandbox with network access and packages already installed, and the self-hosted option places the sandbox on machines you run. Claude Managed Agents, currently in beta, records this choice of where sessions run in an object named the environment.